`bootstrapUrl`, the setting that tells Claude Desktop where Claude for Government is, must contain the host exactly as it was provided to the agency. An alias the agency creates itself does not work there. Examples include a DNS record, a redirect, or a reverse proxy under the agency's own domain that forwards to Claude for Government. Two rules block such an alias: Claude Desktop accepts sign-in addresses only on the host in `bootstrapUrl`, and Claude for Government answers sign-in only on the host provided to the agency.